A maintenance fitter repaired a press, and rejects seem to have started soon afterwards. He asks whether an investigation would really treat a fix as a suspect. The root-cause-capa skill in Anthropic's Claude for Manufacturing plugin does, in its check for correlation with a maintenance event. The check asks whether the machine was serviced, adjusted or repaired shortly before the failures began. The skill's reasoning is that a repair is a change, and a change is a candidate cause, including because it may have been done wrong. There is a condition. The check depends on aligned timestamps, so it is gated on `time-alignment.md` verifying. Where alignment fails, the check does not run and the output says so, and the skill has it reported separately from checks that ran and found nothing.